**What should I save before updating the self-hosted Agent Proxy on a VM? My plan was to copy everything, key included, to my home directory.**

Change that plan: leave out the key and the CA (certificate authority) files, and use a root-only location.

First print the Claude Code version of the proxy's account, using the account and path from your unit, the proxy's systemd service file:

```bash
sudo -u agent-proxy -H /var/lib/agent-proxy/.local/bin/claude --version
```

Record that version for a rollback, along with the unit, settings, request hook, and file owners and modes. Then, as root, keep copies of the unit, its drop-ins, and any hooks folder or `EnvironmentFile=` file that the unit names. Put them in a folder that only root can read or write.